**I cut injected text out of the history and now get a 400**

*Our Claude Opus 5.6 agent picked up injected text, so I deleted it from an earlier message. The Claude API now says a thinking block is bound to a different conversation. Just set `"drop_block"`, right?*

Not in this case. Deleting that text changed the content before the thinking block, which is why the preserved-thinking prefix check failed. The usual quick fix is `thinking.block_binding.prefix_mismatch_behavior: "drop_block"` with the beta header `anthropic-beta: thinking-binding-controls-2026-08-01`, but it has exceptions. When the error follows removal of a secret, personal data, or injected text, remove the thinking by hand instead. Do the same when your requests turn thinking off. Keep in mind that removing only the single block named in the error isn't enough.